**Claude reports that its code can't start a subagent**

During a session in Claude Code's experimental Code Mode, where Claude writes JavaScript to make tool calls, Claude might tell you that its code is unable to start a subagent. Check your permission settings, such as `~/.claude/settings.json`, for `"REPL"` in the `ask` list. That entry asks for your approval of each piece of code before the `REPL` tool runs it. Taking the `REPL` ask rule out is the fix.